Before a portfolio can be scanned for AI opportunities, Claude needs to know which companies are in scope. A user can settle this up front by passing either a path to a quarterly materials folder or company names as the argument. If the user passes neither, the instructions have Claude ask which companies belong in the scan and ask for their latest quarterly materials. This handling of input is written into the `ai-readiness` slash command, part of the private-equity plugin in Anthropic's GitHub repository anthropics/financial-services, in these lines:

```text
If a folder or company list is provided, use it. Otherwise ask which companies to include and for their latest quarterly materials.
```